**Where's the global switch for PR Steward?**

*I don't want to stop it PR by PR. Is there one place to dial it down for everything I open on GitHub?*

There is, in your claude.ai settings. Open **Settings > Code** and go to **PR Steward** (https://claude.ai/settings/claude-code#pr-steward). There you select how much PR Steward, the agent that works on the GitHub pull requests you open, does on them. Four options are available: **Off**, **Only when tagged**, **Act on its own**, and **Customize**. The choice covers all the pull requests that you open. One prerequisite applies: changing the setting requires a connected GitHub account.